**Q: My understanding is that Anthropic wants people to finish another course before taking "Real world prompting." True? If so, which one, and why?**

That's correct. Anthropic strongly recommends completing its "Prompt engineering interactive tutorial" before continuing with "Real world prompting." Both courses are in the GitHub repository anthropics/courses. The reason Anthropic gives is that the interactive tutorial provides an in-depth exploration of various prompting techniques with hands-on exercises. "Real world prompting" then teaches how to incorporate key prompting techniques into complex, real world prompts, and it is designed for experienced developers, particularly those who have finished that tutorial. The repository's suggested sequence matches this advice: the interactive tutorial comes second and "Real world prompting" comes third. Anthropic phrases it as a strong recommendation for anyone who hasn't yet gone through the tutorial.